**Q: Why does the buyer-list skill in Anthropic's Investment Banking plugin care how old a PE fund is?**

A: A fund's stage can affect its appetite for a deal. For financial sponsors, meaning private-equity (PE) and other financial buyers, the buyer-list skill in anthropics/financial-services advises checking two things: fund vintage, which indicates when the fund began, and deployment pace, which is how quickly it is investing its capital. The skill's reasoning is that a fund nearing the end of its investment period may be more motivated to buy. It words this as a possibility, with "may", so it is not a certainty about any given fund.